Claude Platform on AWS lists every Opus, Sonnet, Haiku and Fable model that the Claude API lists for the browser and computer use SDK toolsets, 11 in total. These toolsets are Python and TypeScript classes for browser and desktop agents, available here in beta through the Messages API. The models are Claude Opus 5.6, 5.5, 5 and 4.8, Claude Sonnet 5.6, 5.5 and 5, Claude Haiku 5.5, and Claude Fable 5.2, 5.1 and 5.